# Decision guide: is my Claude Code session still running after this message?

Several Claude Code messages about restarting or opening Claude Desktop sound alike, but they leave you in different places. Match the message first, then act.

**`Cannot switch renderers while work is running in the background`**
You are still in the session. You ran `/tui` to change renderers while something like a subagent or a background shell was active, and a restart would have abandoned it. Either wait until it ends or stop it through `/tasks`, then repeat `/tui fullscreen` or `/tui default`.

**`Can't restart while work is running or Remote Control is connected`**
No restart took place, and the session keeps running unchanged. Do what the message says to fix it.

**`Claude Code couldn't restart. Your conversation is saved. Start Claude Code again and run /resume to pick it up.`**
Claude Code has exited with status 1 because it could not start its replacement process, for instance during a switch to or from fullscreen rendering. The conversation is on disk. Start `claude`, pick the conversation from `/resume`, and widen the session picker if it isn't shown.

**`Claude Code couldn't restart. Start Claude Code again.`**
The process is gone here too, but the restart had no conversation to reopen, as happens when `/tui` is the first input of a new session. Running `claude` is enough.

**`Couldn't open Claude Desktop`**
The system command that opens Claude Desktop failed, and it is shown in parentheses. If you used `/desktop` or `/app`, the session stays in the terminal. If you used `claude --desktop` in the shell, that command exits with status 1, and its message lacks the `Error:` prefix.